**Python: I passed an empty list for settings and nothing changed**

*I set `setting_sources=[]` so my Claude Agent SDK script would ignore my settings files, but they still load. Is the name wrong?*

The name is right. `setting_sources=[]` is how the Python Claude Agent SDK runs isolated from filesystem settings, and it corresponds to `settingSources: []` in TypeScript:

```python
from claude_agent_sdk import ClaudeAgentOptions

options = ClaudeAgentOptions(setting_sources=[])
```

Check your installed version first. Python SDK 0.1.59 and earlier handled an empty list exactly as if the option were missing, which means user, project, and local settings load. Upgrade `claude-agent-sdk` to a release after 0.1.59 before depending on it. Even then, some inputs aren't controlled by this option and are read despite the empty list.